A history in which the old messages stay put, a summary block trails them, and the Claude API drops them automatically is the layout of threshold compaction. A history that opens with the summary block, the summarized messages having been taken out by the application itself, is the layout of on-demand compaction, the beta feature behind `compact-2026-09-04`. A developer moving from the first to the second has to add the removal step and move the block to the first position in `messages`.